**Decision guide: where a program goes in an asset-comps map**

The asset-comps skill in Anthropic's anthropics/life-sciences repository ranks a subject drug asset's competitors at Levels 1 to 4. During synthesis, level and status decide where each program appears.

**Level 1, ordinary case.** The program gets its own row in the Main rivals table, below the subject asset's row, with approved drugs first and the rest by stage, latest first. It also gets one paragraph: mechanism, key efficacy and safety, major limitations and, last, how it compares with the subject asset.

**Level 1, same target but not yet at Phase 2.** It shares one row and one paragraph with the other such programs.

**Level 1, confined to one country outside the US and EU.** If it is under review or in trials only there and approved nowhere for the indication, it joins a second shared row and paragraph. A program under FDA or EMA review, or in US or EU trials, keeps its own row and paragraph. Each group row sits at the group's latest stage and names every program with company and stage, and the cited figures go in the Pipeline table.

**Level 2.** The drug gets a paragraph and stays out of Main rivals, unless it is the usual first-line treatment, which takes one "Usual first treatment" row. A category with three or more Level 2 drugs that get paragraphs also gets a table.

**Minor standard-of-care drug, or marketed at Level 3 or 4.** It gets a bullet of one or two sentences under "Other programs".

**Level 3 or 4, still in development.** It goes in the Pipeline table, ordered latest stage first.

**Withdrawn or failed.** The Withdrawn/Failed table records drug and company, what happened and why, and the lesson for the subject asset.